Enabling prompt caching on a tool's output takes a piece of metadata on the result: `cache_control` with the value `{"type": "ephemeral"}`. Rewriting the output into another form is a second job done at the same point, between tool execution and the next request to Claude. The Claude API's SDK tool runner (beta), which automates the tool-use loop, covers both jobs under modifying tool results. Check your language first. The Go runner has no hook for the enclosing `tool_result` block, and the C# runner currently offers no way to edit results before they are appended.